A warehouse inventory bot lets Claude call a stock lookup tool. The developer runs a JSON parser on each streamed chunk of the call's arguments and gets a pile of syntax errors.

In the Claude Messages API, the arguments of a `tool_use` block stream as `input_json_delta` deltas, each holding a partial JSON string in `partial_json`. The approach that works is to accumulate those strings and parse the JSON once the `content_block_stop` event arrives for that block.

She has two kinds of help available. A library such as Pydantic can do partial JSON parsing, or the Anthropic SDK's streaming helpers can handle the job. In the Python and TypeScript SDKs, the helpers also give access to the parsed `input` incrementally as it streams, which suits a screen that fills in the arguments as they arrive. The bot should run the lookup only when the stop reason is `tool_use`.